# Timeline: from the last write to a retired EFS bucket

Consider a team on Claude Platform that has moved its final workspace off an Amazon S3 bucket used for Enterprise Frontier Safeguards (EFS, beta). The bucket now shows as **Draining**, and the organization is eligible to delete its storage destination because Anthropic's records show internal-tools use alone.

**While the retention period runs.** The team touches nothing. An early delete under `slab/` or `media/` would lose data without any warning from Anthropic.

**A few days after retention ends for the last data sent.** Most of both prefixes has left by itself. The team inspects them at the top of the bucket and again under `safeguards-data/`, finds some remaining objects, and deletes those without a version ID.

**At least 3 days after each delete.** In this versioned bucket, a delete by Anthropic's maintenance role adds only a delete marker and keeps the old version. Lifecycle rules later delete the version permanently and then drop the marker. Versions and markers both count as content, so the team waits for the rules to clear them, after its own deletes too.

**Deletion day.** With Anthropic's access still in place, an administrator opens the Data retention page in the Claude Console, finds the row under **Storage destinations**, and selects **Delete** in its menu. A refusal would come with a message giving the reason. The row is still there a few minutes later, so the administrator selects **Finish deleting**. A row still listed after an hour would mean contacting the Anthropic account team.

**Afterward.** The delete removed nothing from the bucket. Transcripts, Safety Cases and the team's responses can still be read by anyone with access to the bucket and its key. Before anyone uses it for customer-owned storage again, it must be emptied, earlier file versions included.